**Why every failure seems to be called "error"**

A developer who prints the top-level `type` of failed responses from the beta Claude Managed Agents endpoints will see the same word, `"error"`, each time. That outer field does not classify anything. In the standard Anthropic API error format, which these endpoints use, the category is nested one object deeper, in `error.type`, and the explanation is next to it in `error.message`. In the fragment below, the useful category is `invalid_request_error`.

```json
"error": {
  "type": "invalid_request_error",
  "message": "Description of what went wrong"
}
```